**Q: I've worked with a number of MCP connectors and like to know the tool surface before adding one. Which tools does Taskrabbit Booking Assistance give Claude?**

The Claude marketplace listing for Taskrabbit Booking Assistance, the Taskrabbit MCP connector for finding and booking local Taskrabbit services, names three tools:

```
check_service_availability
generate_deep_link
list_supported_services
```

The listing gives the tools by name and describes the connector's behavior as a whole. Claude checks service availability and pricing in the user's location. If the service is available, Claude asks scoping questions about details such as room count and space type, then surfaces local pricing and connects the user with a booking link.